Joining a meeting with the Zoom Meeting SDK for Web has to wait until initialization finishes. Code that places the two calls one after the other runs the join too early:

```javascript
// WRONG
ZoomMtg.init({ leaveUrl: '...' });
ZoomMtg.join({ ... }); // Too early!
```

The Zoom plugin's troubleshooting guide, part of the anthropics/knowledge-work-plugins repository, corrects this by giving `ZoomMtg.init` a `success` callback alongside `leaveUrl` and calling `ZoomMtg.join({ ... })` from inside that callback. An app that skips this ordering sees Error 2, whose message is "Meeting not initialized".